**I set `logLevel: "debug"` but pino shows no debug lines from the Claude client**

*Using `@anthropic-ai/sdk` with `pino()` as the logger. I assumed the SDK's log level was the only switch. What am I missing?*

Two filters are involved. In the Anthropic TypeScript SDK, the `logLevel` client option decides which messages get handed to your custom logger. After that, the logger applies its own level and can hide more. Pino's default level is "info", which discards debug messages even when the SDK sends them.

Set both to debug:

```typescript
import Anthropic from "@anthropic-ai/sdk";
import pino from "pino";

const logger = pino({ level: "debug" });

const client = new Anthropic({
  logger: logger.child({ name: "Anthropic" }),
  logLevel: "debug"
});
```

The reverse also applies. A pino logger at debug level receives no debug messages if `logLevel` stays at its default, `'warn'`, because the SDK filters them first.